A florist chain streams bouquet suggestions from the Claude API to its storefronts. When a suggestion fails partway, the team wants to know whether the monthly spend cap was the reason, yet the branch for that cap's class never fires.

After a stream starts, errors come as error events, which a code's own class doesn't catch. Besides its `error.type`, an event can have an error code, and the handler reads and compares that value. The accessor is `error_code` in Python, `errorCode` in TypeScript, `ErrorCode` in C#, `errorCode().orElse(null)` in Java and `getErrorCode()` in PHP. The value to match is `"enforced_spend_limit_reached"`, while Ruby code compares with the symbol `:enforced_spend_limit_reached`. Use the latest SDK version.

```python
client = anthropic.Anthropic()

try:
    with client.messages.stream(
        model="claude-opus-5-6",
        max_tokens=1024,
        messages=[{"role": "user", "content": "Suggest an autumn bouquet"}],
    ) as stream:
        for text in stream.text_stream:
            print(text, end="", flush=True)
except anthropic.APIStatusError as e:
    if e.error_code == "enforced_spend_limit_reached":
        print("\nSpend cap reached")
    else:
        raise
```